Tomasz, a data engineer, ran an agent over a sample customer and got a cheerful report. A colleague insists the account is in trouble, but Tomasz has reread the customer record and finds nothing wrong.

He is working on account A-2201 in the account-intelligence breakout of Anthropic's Agent SDK workshop, and the deciding evidence is stored elsewhere. It lives in `tickets.json` as interaction INT-0917, a February 4 email from Sarah Vance, the day-to-day owner at Pelledryn Data Sciences. She wrote: "David Oyelaran announced yesterday that he's leaving Pelledryn Data at the end of the month. He's been our exec sponsor for the platform since we brought it in."

An agent that reads only the account record in `customers.json` never sees this note. Tomasz needs a prompt that tells the agent to review interaction history, as the starting `SYSTEM_PROMPT` in `config.py` does.